A product counsel at a software firm has to say how risky a new AI feature is under each law that applies, and every law sorts systems differently.

The aia-generation skill, which runs AI impact assessments in the AI Governance plugin of Anthropic's claude-for-legal repository, has Claude work regime by regime. For each applicable one, Claude researches the regime's own tier taxonomy, for example prohibited / high-risk / limited / minimal or that regime's equivalent. It then finds the criteria for each tier, citing primary sources with pinpoint references, and places the system in a tier according to its function, the parties it affects and how consequential its decisions are. Claude also looks for prohibited practices the system might touch; any possible match is treated as critical and flagged immediately. The classification and cited authority go into the assessment, a draft for attorney review.